**Q: I take it the analytics in TreppMCP are canned reports that the agent just downloads?**

That is mistaken. Trepp says the analytics in its TreppMCP connector, listed on the Claude marketplace, are exposed as callable capabilities and are "not static reports." An agent can call those capabilities and compose them into what Trepp calls "real analytical workflows." The analytics layer offers benchmarking, comparables, market aggregates, risk and performance measures, and cash flow analysis. It is one of the connector's three layers, with data and knowledge being the other two.